**Q: I assumed the browser `navigate` tool in the Claude Messages API only takes full URLs with the scheme written out. Is that so?**

That assumption is mistaken on two counts. First, the protocol may be omitted, and it then defaults to https://. This `BrowserNavigateInput` is therefore acceptable:

```json
{"url": "example.com"}
```

Second, the `url` string doesn't have to be an address at all. It also accepts "back", "forward" or "reload" for history navigation:

```json
{"url": "back"}
```

So the single `navigate` tool covers loading a URL, stepping backward or forward through history, and reloading. Besides `url`, the input takes an optional `tab_id`, and the active tab is used when that field is omitted.